When a Claude Code plugin's skill or MCP server fails to appear, check two common misplacements. First, the component may have been put inside `.claude-plugin/`; that folder takes only the `plugin.json` manifest, and components stored there are not loaded. Second, `~/.claude/` may have been mistaken for the plugin's top level. A `.mcp.json` at `~/.claude/.mcp.json` won't load, since components must sit in the plugin's own directory, the plugin root.